**Where Claude Code managed settings are found in the Python SDK**

Claude Code managed settings for an organization are divided into three parts under the API path /v1/organizations/claude_code/managed_settings/: the configuration, the settings for individual RBAC (role-based access control) groups, and the RBAC group default. The Anthropic Python SDK names these parts `configuration`, `rbac_groups` and `rbac_group_default`. All three are reached through one beta namespace, `client.beta.organization.claude_code.managed_settings`.

```python
settings = client.beta.organization.claude_code.managed_settings
settings.configuration.retrieve()
settings.rbac_groups.list(**params)
settings.rbac_group_default.retrieve()
```